A provisioning script that runs more than once against the same Slack channel should be ready for an update's errors on later runs. In the Claude Tag API (beta, Claude Enterprise only), once a channel is set up, a refused repeat leaves its stored values in place, with one carve-out: the reply mode exception that applies after a `409`. The reason is that a setup request (Set Up Slack Channel) acts as an update on an already set-up channel.